**Q: I thought a CMEK key was locked to exactly one Anthropic organization, since it has the org ID on it. Am I wrong?**

On Claude Platform and Claude Enterprise, a customer-managed encryption key (CMEK) can be shared between organizations. The organization ID is what ties a key to an organization, so a shared key carries the Anthropic organization ID of each organization that uses it. If three organizations share one key, all three IDs belong on it. Depending on your key management service, the IDs go in a key policy condition, a label, or a tag. A key missing an organization's ID fails Anthropic's check at **Verify** (**Add** on Claude Enterprise).